A neuroimmunology fellow has her combined gene and protein data registered and ready. She has never trained this kind of model and wants starting settings plus a way to see how training went.

The totalVI reference in the scvi-tools skill of Anthropic's Bio-Research plugin, which covers CITE-seq data (RNA plus surface proteins), builds the model with `n_latent=20` and `latent_distribution="normal"`, or `"ln"`, which the reference labels log-normal. It trains for at most 200 epochs with early stopping and a batch size of 128, and checks training by plotting the `elbo_train` entry of the model's history:

```python
model = scvi.model.TOTALVI(
    adata,
    n_latent=20,
    latent_distribution="normal"  # or "ln" for log-normal
)

model.train(
    max_epochs=200,
    early_stopping=True,
    batch_size=128
)

model.history['elbo_train'].plot()
```

These lines come after `scvi.model.TOTALVI.setup_anndata` has been run on `adata`.